A developer at a logistics company built a shipment-tracking agent months ago and never said where its model calls should run. A colleague now asks which geography serves them, and nothing in the agent's setup answers the question.

The answer is in the workspace. In Claude Managed Agents, an agent can pin its inference geo (the geography where model inference runs) by setting `inference_geo` in its model configuration. An agent with no such pin follows the workspace's default inference geo on each request. On the Claude API, that default is the `default_inference_geo` setting in the Claude Console.

If the workspace default is `"us"`, the unpinned agent's requests run only on US-based infrastructure. If it is `"global"`, they may run in any available geography. To give the tracking agent its own fixed geography instead of inheriting the default, the developer adds the `inference_geo` pin.